# The `tool_decision` event in Claude Code

Among the OpenTelemetry events that Claude Code exports, `tool_decision` answers permission questions. It states whether a tool call was allowed or denied and where that decision originated, such as configuration, a hook, or the user. A detection rule built on it reads `decision`, `source`, `classifier_verdict`, `permission_mode`, and `tool_name`. Setting `OTEL_LOG_TOOL_DETAILS=1` makes `tool_parameters` available as well.

**Hook refusals.** A call that a hook refused has `decision` equal to `"reject"` and `source` equal to `"hook"`. The `tool_use_id` attribute is the third key attribute for this signal.

**Auto mode.** The presence of `classifier_verdict` marks events in which the auto mode classifier allowed or blocked the call. The attribute is also present when Claude Code denied a call with no verdict from the classifier, and its value is then `"no_verdict"` or `"unavailable"`. The related `classifier_category` attribute depends on `OTEL_LOG_TOOL_DETAILS=1`.

**Permission modes.** Querying `permission_mode` together with `session.id` reveals the permission mode under which each tool call was checked. Calls made by subagents are included.

**MCP calls.** Tools from Model Context Protocol (MCP) servers appear in the same event, which records the allow or deny outcome and whether config, a hook, or the user produced it. To learn which server and tool were involved, set `OTEL_LOG_TOOL_DETAILS=1`, and `tool_parameters` will contain `mcp_server_name` and `mcp_tool_name`.